**Two ways to reposition the pointer with no click**

What Claude knows about the destination decides how the pointer moves in the browser use tool (`browser_toolset_20260801`) on the Claude API. If the destination is a viewport coordinate, either of two members can reach it. If the destination is an element identified by reference, such as a menu item returned by `find`, only one can, because the other takes coordinates exclusively. The coordinate-only member is `mouse_move`. The one that rests the pointer over a coordinate or a referenced element without clicking is `hover`.